Priya runs IT for a logistics firm whose staff use Claude for chat and for longer Cowork tasks. Her help desk keeps getting the same ticket: which option in the model list should I click? She wants a setting that makes that choice for people.

Anthropic released such a setting on December 14, 2026, when it introduced a model router, in beta, for Claude Enterprise. The router works in the unified Claude experience, the version of Claude that brings chat and Cowork together. In the model picker it shows up under the name "Auto." An admin has to turn it on first; once Priya does, Auto becomes the default in the picker for the members she gave it to. From then on, Claude chooses among Claude Haiku 5.5, Sonnet 5.5 and Opus 5.5 for each new chat.